A special education teacher has been burned by worksheets whose last question is sliced off at the bottom, and by others that waste half a sheet under an oversized heading. The file `rendering/claude-artifact.md`, in the `k12-lesson-plan-creation` skill of Anthropic's anthropics/k12-teacher-skills repository, addresses both problems on its fixed US-Letter Design pages.

Claude is told to plan each page's height before writing it and to budget element heights, because anything rendered past a page's limits is cut off. It fills each page before starting the next. A new page begins when the next task or section will not fit, or where `lesson.json`, the lesson's content file, starts one. When a writing space or grid is last on a page, it runs down to the bottom margin, and the extra height goes to the space someone writes in, never to a header.